Before writing any application code, Lars, a freelance developer, wants a quick terminal check that his API key works and that he can see skills on Anthropic's own API, without going through a cloud provider.

A plain curl call to the beta List Skills endpoint of the Claude API does it. The request goes to `https://api.anthropic.com/v1/skills`, sends the version header, and passes his key as a bearer token in the `Authorization` header:

```bash
curl https://api.anthropic.com/v1/skills \
    -H 'anthropic-version: 2026-10-21' \
    -H "Authorization: Bearer $ANTHROPIC_API_KEY"
```

Lars exports `ANTHROPIC_API_KEY` in his shell first so the variable expands inside the double quotes. A successful call returns a 200 response with a `data` array of skills and a `next_page` token. With no `limit` given, the page holds up to the default of 20 results.